Traffic from a signed-in Claude Code terminal in a Claude Desktop third-party (3P) organization can have three destinations. Model requests, content included, reach the organization's provider or gateway, or the provider's base URL when the administrator has set one. Telemetry with the selected content reaches the organization's OpenTelemetry collector, provided a collector is configured. Anthropic is contacted for sign-in, for the organization's settings, and for a few further things that include Claude Code's own telemetry. This pattern holds while the terminal uses the connection defined on the **Connection** page of the Enterprise Admin Console.